# Questions and answers: what each Cowork restriction covers

These answers are for administrators of Cowork (local mode), the local Cowork sessions in Claude Desktop on macOS and Windows.

**What can shell commands reach when Allow network egress is off?**
Shell commands run in a virtual machine (VM) on the member's computer. After an Owner turns off **Allow network egress** under **Code execution** in **Organization settings > Capabilities**, the VM's reach shrinks to `anthropic.com` and `claude.com` hosts. The organization's OpenTelemetry collector is also reachable when Cowork monitoring is set up.

**Is that toggle specific to Cowork?**
No. Code execution in chat follows the same toggle.

**Does it limit connectors or web search?**
It limits neither, because neither travels through the VM.

**Can an MCP setting block connectors instead?**
The Claude Code managed setting `allowManagedMcpServersOnly`, combined with an empty `allowedMcpServers`, can't. Connectors and Cowork's built-in tools fall outside it. What it blocks in Cowork are the MCP servers that plugins provide.

**Which key keeps plugins out of Cowork tasks entirely?**
With the Claude Code managed setting `disableSideloadFlags` in place, Claude Desktop hands no plugins to Cowork tasks.

**Do the two Claude Code keys always apply?**
They apply when they are on the computer, in a `managed-settings.json` file or a device management policy for Claude Code. They stop applying if the Claude Desktop policy sets `requireCoworkFullVmSandbox` to `true`.